Version 1.49.0 of the Anthropic Go SDK, released 2026-06-09, added the models `claude-mythos-5` and `claude-fable-5`, with support for server-side fallbacks on refusal. For API providers that do not support server-side fallbacks, the release included a client-side fallbacks middleware. Version 1.61.0 (2026-07-24) extended this work by expanding the client-side fallback credit token types and adding a default option for server-side fallbacks.